**`advisor_redacted_result`, listed by model family**

`advisor_redacted_result` marks encrypted advisor output in the Claude API's advisor tool (beta), where a request's model consults a higher-intelligence advisor model. It is the type of the `content` in the `advisor_tool_result` block whenever one of these advisors answers:

| Family | Versions |
|---|---|
| Claude Fable | 5, 5.1, 5.2 |
| Claude Mythos | 5, 5.1, 5.2 |
| Claude Opus | 5, 5.5, 5.6 |
| Claude Sonnet | 5.5, 5.6 |
| Claude Haiku | 5.5 |

Its `encrypted_content` field can be replayed but not read.